**The same tool servers on every machine**

An evaluation script written by Amara gave different results on her laptop and on a colleague's. The colleague had extra MCP (Model Context Protocol) servers in his personal configuration, and the agent was picking them up alongside the ones the script specified.

The `strict_mcp_config` option in the Claude Agent SDK for Python solves this. Version 0.1.74 added it to `ClaudeAgentOptions`. When it is `True`, the CLI uses only the MCP servers passed via `mcp_servers` and ignores project, user and global MCP configurations, so the set of servers is fully deterministic.

```python
def make_options(servers):
    return ClaudeAgentOptions(mcp_servers=servers, strict_mcp_config=True)
```

Amara must list every server the script needs in `mcp_servers`, because one defined only in a project configuration is ignored too.